A game wanted as a present, or one meant for a website, falls within the stated scope of a skill offered through the Claude marketplace. The genres its description lists run from platformers, racing games and shooting games to puzzle, quiz, card and arcade games. The skill covering these cases is video-game-studio, which the Video Game Studio plugin includes.